**Q: Can my agent ask a second model for advice without also being allowed to spin up other agents? I thought multiagent was all or nothing.**

It can. In Managed Agents (beta on the Claude API; `POST /v1/agents` needs `managed-agents-2026-04-01` in `anthropic-beta`), a `multiagent` configuration of `type: "multiagent_20261001"` has three members: `advisor`, `subagents` and `workflows`. Each is switched independently with `type: "enabled"` or `type: "disabled"`. An enabled `advisor` includes a `model` that the session's primary thread can consult mid-turn, while a disabled `advisor` means the agent has none. A returned agent with only an advisor shows this:

```json
{
  "type": "multiagent_20261001",
  "advisor": {"type": "enabled", "model": "..."},
  "subagents": {"type": "disabled"},
  "workflows": {"type": "disabled"}
}
```